A developer of transcription software wants her Windows bot to enter the meeting only once its sign-in has been accepted, so she needs to know where that verdict shows up. With the Zoom Meeting SDK for Windows, an authentication listener derives from `IAuthServiceEvent` and receives the result in `onAuthenticationReturn(AuthResult ret)`. The value `AUTHRET_SUCCESS` means authentication succeeded. The Zoom plugin's Windows skill, in Anthropic's knowledge-work-plugins repository, shows it inside a class declared as `class AuthServiceEventListener : public IAuthServiceEvent`:

```cpp
void onAuthenticationReturn(AuthResult ret) override {
    if (ret == AUTHRET_SUCCESS && onAuthComplete) {
        onAuthComplete();
    } else {
        std::cout << "Auth failed: " << ret << std::endl;
    }
}
```

`onAuthComplete` is a function pointer passed to the constructor. In the example it points to `OnAuthenticationComplete`, which prints a success message and calls `JoinMeeting()`.